**Exit code 143 from Claude Code in print/SDK mode**

Code 143 is the exit status of a Claude Code process in print/SDK mode that has been told to terminate, and any commands it was running get stopped too. Release 2.1.236 kept both outcomes but removed two records formerly written on the way out: an interrupted turn and synthetic tool denials. The signal that triggers this shutdown is SIGTERM.